An engineer who maintains her team's internal tooling is curious about what happens at the moment a colleague starts a repeating task in Claude Code, and where the typed words end up. In the Ralph Loop plugin from the anthropics/claude-plugins-official repository, the `/ralph-loop` command begins by executing a setup script that initializes the Ralph loop, the cycle that feeds Claude the same prompt until the task is complete. The command file `plugins/ralph-loop/commands/ralph-loop.md` does this in a block fenced with ```` ```! ````:

````
```!
"${CLAUDE_PLUGIN_ROOT}/scripts/setup-ralph-loop.sh" $ARGUMENTS
```
````

The script is `setup-ralph-loop.sh` in the `scripts` directory under `${CLAUDE_PLUGIN_ROOT}`, and `$ARGUMENTS` passes along the user's arguments. Her colleague's task prompt, together with any `--max-iterations` or `--completion-promise` option, therefore goes to that script.